**Q: A colleague mentioned "the four Ds" of working with AI. What are they, and where do I learn them?**

They are Delegation, Description, Discernment, and Diligence, together called the 4D framework. You can learn them in "AI Fluency: Framework and foundations", one of the starting points in Claude Academy's AI Fluency collection. It uses the 4D framework to teach collaboration with AI that meets four standards: effective, efficient, ethical, and safe. It appears first in the collection's "Start here" group, which makes it a natural entry point for someone who has just heard the term.